Claude Sonnet 5.6 (`claude-sonnet-5-6`) has a set of request requirements, and Anthropic describes them under the heading "Request requirements" in the model's migration guide. That part of the guide covers settings that can make a request return a 400 error. Three examples are forced tool use, prefill, and sampling parameters. These are named as examples, so they should not be read as the complete list. The address is https://platform.claude.com/docs/en/models/sonnet-5-6/migration-guide#request-requirements.